A team using Enterprise Frontier Safeguards (beta) on Amazon S3 may want Safety Case files, Safety Notice files or response files to stay in its Case bucket past the 2,555-day default. That is configured while deploying the setup file, using `review_expiry_days` with Terraform or `ReviewExpiryDays` with CloudFormation. The same day count also caps how long an old copy lingers, because a file of these kinds that gets deleted, replaced or expired is held as a noncurrent version for up to that many days.